A blind product manager named Tobias is reviewing a Claude Design design with a screen reader on Windows. He has tabbed to the "Comment" button in the artifact panel's header and wants to know what pressing it will change, and how to confirm that it worked.

Pressing Enter or Space on that button (Return or Space on a Mac) turns on comment mode, a state in which the next thing he chooses gets a comment. Two things confirm the switch: focus moves from the header into the artifact, and the button's name changes from "Comment" to "Done commenting." A Claude Slides deck behaves the same way. Comment mode is for decks and designs only, since Claude Docs has a separate comment shortcut, and people with view-only access can't add comments.